Before members can move their standalone Claude Science app work into Claude, an admin has up to two switches to check, and organizations with HIPAA compliance enabled face a cutoff: no work can be added after March 31, 2027. For custom roles, the switch is **Add previous Claude Science app work** in **Organization settings > Roles**, turned on in each role that needs it. For the organization as a whole, it's the one in **Organization settings > Claude Science**, which must be on if shown: **Allow members to add previous Claude Science app work**.